**Q: Our iOS developers want the simulator inside Code in Claude Desktop. I figured it shows up automatically once Xcode is installed. Why don't they see it?**

Xcode alone isn't enough in a third-party (3P) deployment, because the feature is off by default. Claude Desktop v19.9903.0 (2026-12-10) added the 3P setting `iosSimulatorEnabled`, which shows the iOS Simulator in Code. You have to turn it on, and each developer's computer needs macOS 15 or later with Xcode. Consider one detail before you enable it: Claude's simulator tools run outside Code's sandbox. If your developers still see nothing after you turn on `iosSimulatorEnabled`, check their macOS version, their Xcode install, and their Claude Desktop version.